**Use memory in sessions and the memory migration copy**

The **Use memory in sessions** toggle, under **Settings > Your Claude** in Claude (third-party), decides whether a user's memory gets copied to Claude Enterprise. Claude (third-party) is Claude Desktop on a cloud provider. In organizations where Anthropic has turned on memory migration, what counts is the toggle's state at the time Claude Desktop runs the copy. If it's off then, Claude copies none of that user's memory and makes no second attempt, even if the user switches the setting on afterward.